Storing a setting on a Slack channel, or attaching a Claude Tag Bundle to it, rules out replacement of its record in the beta Claude Tag API, which only Claude Enterprise organizations can use. So does setting the channel up with settings from the start. Two values give no such protection: the model that a code channel begins with, and a reply mode that a person picked in Slack, although reads may show it. A channel created without settings, such as by adding Claude in Slack, that holds only those values can still be replaced.